**Three sections or seven for a project's root CLAUDE.md**

A root-level CLAUDE.md file can be kept to three sections below the project name and one-line description: Commands, Architecture and Gotchas. A fuller version reaches seven by inserting these four between Architecture and Gotchas:

```markdown
## Key Files

- `<path>` - <purpose>

## Code Style

- <convention>

## Environment

- `<VAR>` - <purpose>

## Testing

- `<command>` - <scope>
```

The claude-md-improver skill, in the claude-md-management plugin of Anthropic's claude-plugins-official repository, calls the shorter layout Project Root (Minimal) and the longer one Project Root (Comprehensive).